**Q: My understanding is that I'd type /project-conventions before each coding session to load our style rules. Is that how the example works?**

No. The `project-conventions` example in the claude-code-setup plugin's skills reference is a Claude-only skill, so users cannot invoke it. The line `user-invocable: false` makes it background knowledge that Claude applies automatically, and its description says to apply it when writing or reviewing code:

```yaml
---
name: project-conventions
description: Code style and patterns for this project. Apply when writing or reviewing code.
user-invocable: false
---
```

The sample body has three headings. "Naming Conventions" includes PascalCase for React components and kebab-case for files. "Patterns" includes preferring composition over inheritance. "Forbidden" rules out `any` types, `console.log` in production code and synchronous file I/O.